**Model family aliases under organization restrictions**

A model family alias in Claude Code is one of `opus`, `sonnet`, `haiku`, or `fable`. Claude Code treats it as a request for the family rather than for the family's newest version. On the Anthropic API and on Claude Platform on AWS, a restricted alias resolves to the newest version that the organization's settings permit, and the substitution notice names that version. `/model <alias>` is rejected only when every version of the family is restricted. Before v2.1.205, the newest version alone decided whether the alias was substituted or rejected, even when an older version was allowed.